An engineer at a shipping company inherits a monthly script that reports the Claude Enterprise organization's spending. She has heard that the endpoints it calls are old and wonders whether the script will break before quarter close.

The script calls the Claude Enterprise Analytics API report endpoints under `/v1/organizations/analytics/`. There are four of them: `usage_report`, `cost_report`, `user_usage_report` and `user_cost_report`. They are legacy, and they remain supported, so she can keep running the script.

When she chooses to move, the destination is the Usage and Cost Analytics API, which is in beta. It has two endpoints. `GET /v1/organizations/analytics/usage` reports token counts and request counts, and `GET /v1/organizations/analytics/cost` reports cost in USD. Her existing `read:analytics` key carries over, and each request adds the header `anthropic-beta: analytics-usage-cost-2026-08-24`.